**Worked example: effective Claude Tag settings for one workspace**

Suppose an organization has set up a Slack workspace in Claude Tag and reads it through the Anthropic Terraform provider, which is in public beta:

```hcl
data "anthropic_beta_claude_tag_slack_workspaces" "example" {
  slack_workspace_id = "T0123ABCD"
  include_inherited  = true
}
```

With `include_inherited` on, `settings` shows what applies once the organization's Slack defaults are counted. Assume the two levels store the following.

| Setting | Organization's Slack defaults | Workspace |
|---|---|---|
| `environment_id` | an `env_` value | a `ccpool_` value |
| `guest_policy` | `restrict` | not set |
| `instructions` | "Reply briefly." | "Use metric units." |
| `model` | not set | not set |

**`environment_id`.** This setting says where Claude's sessions run. A value beginning `env_` names an environment, and one beginning `ccpool_` names a self-hosted runner pool. The nearest level that sets it decides, so the workspace's `ccpool_` value applies.

**`guest_policy`.** The policy covers what Claude does in a channel while a Slack guest is in it, and its options are `allow`, `channel_only` and `restrict`. It too is decided by the nearest level that sets it. The workspace sets none, so `restrict` from the defaults applies.

**`instructions`.** Here neither level overrides the other, because instructions add up. The text from each level that sets them is joined, broadest first, so "Reply briefly." comes before "Use metric units." The list in `sources.instructions` names the contributing levels in that same order.

**`model`.** Either level could have supplied a model identifier or the name of a model line, and the nearer one would have decided. Since neither did, Claude uses the product's default model.